Each Monday, the operations lead at a résumé-writing platform that serves recruiting agencies wants a short list: agencies that Anthropic is currently limiting or has cut off. The developer's draft script pulls every customer record and inspects them one at a time.

The platform already identifies agencies through user profiles, the Claude Platform feature that tells Anthropic which end customer an API request is for. From October 21, 2026, listing profiles through the `/v1/user_profiles` endpoints accepted an `enforcement_status[]` filter, added to find the profiles that have an open restriction or ban.

The script can therefore list profiles with `enforcement_status[]` and skip the loop over the whole customer base. For the report's detail, each profile carries `enforcement_status` and `enforcement_actions`, two fields added the same day that show whether Anthropic has restricted or banned that end customer.